After the network team at a ferry operator changes its outbound gateway, Claude can no longer look up sailing timetables. The deployment was already running, and the component that connects out to Anthropic now logs `certificate signed by unknown authority`.

That component is the tunnel client of an MCP tunnel in Claude Enterprise. For this message, the fix is the forward proxy procedure for MCP tunnels. The engineer starts at the step **Choose what the forward proxy inspects** and follows the procedure from there. At **Continue the deployment**, he picks the case for a running stack.

The log that shows the message decides which case applies. The same text can appear in the setup component's log, and there the procedure starts at the same step but continues with the case for a failed setup.